A hard workload running at `medium` on Claude Opus 4.8 may show under-thinking. Direct prompting is available for finer control, but the first lever is the effort parameter, which balances Claude's intelligence against tokens spent. More generally, when reasoning on a complex problem looks shallow, moving to the `high` or `xhigh` level is advised instead of working around the problem in the prompt.